Jun volunteers as the maintainer of a community radio station's web server, where SSH listens on port 2222. He wants the other two volunteers to start Claude Code on that server from a bookmark without having to remember the number.

A Claude Desktop SSH link handles this. It is a `claude://code/new` link that opens Desktop's page for starting a new session on an SSH host, and it has an optional `ssh_port` parameter whose value is a port number from 1 to 65535. The port goes in that parameter, next to the required `ssh_host`:

```text
claude://code/new?ssh_host=radio.example.com&ssh_port=2222
```

Since 2222 falls inside the range, the value is valid, whereas 0 or 70000 would be outside it. Both volunteers need Claude Desktop v2.110.0 or later, the version that SSH links require.